**Q: Where exactly do I say which JWTs get in, and what they're allowed to do once they're in? I can't find that on the issuer.**

In Workload Identity Federation for the Claude API, that lives on the federation rule (`fdrl_...`). The issuer only registers your identity provider, through an issuer URL and a JWKS source. The rule binds that issuer to a service account and defines three things:

- **Match:** the conditions that an incoming JWT must satisfy.
- **Target:** the service account that a matched JWT maps to.
- **Authorization:** the OAuth `scope` granted on the minted token, plus its lifetime in `token_lifetime_seconds`.

In sentence form, a rule says: when a JWT from issuer X has claims that look like Y, mint a token for service account Z with scope S.